**What do I need in place before running evals on Claude Code in CI?**

Four things, according to Claude Academy's AI-native SDLC playbook. Continuous evals are a suite of test tasks that reruns when the agent's configuration changes, and the practice has two prerequisites and two pieces of infrastructure.

Prerequisites:
- A CLAUDE.md file, which is part of the configuration that steers the agent.
- A feedback loop, which the playbook covers in Stage 4: Test.

Infrastructure:
- A CI system that can run Claude Code non-interactively.
- An API key with budget for the eval runs.